A stamp-collecting app locates each stamp on an album page. Having heard that extra pixels get added to images, its developer drafted a calibration step to measure how far everything shifts and subtract that offset.

No offset exists. The Claude API does pad images, but the padding goes only on the bottom and right edges. The origin `(0, 0)` stays at the top-left corner, with x increasing rightward and y downward. Mapping Claude's pixel coordinates back to the album photo therefore takes one linear scale on each axis, shown here in Python:

```python
orig_x = x / resized_w * original_width
orig_y = y / resized_h * original_height
```

Here `resized_w` and `resized_h` are the size Claude resized the photo to before padding, computed with the limits of the called model's resolution tier. Don't use the padded dimensions, and don't pad the image yourself.